Freelancer Nadia juggles Google Cloud projects for four clients and can't remember which one her terminal last pointed at. One client has just asked her to start calling Claude through its project.

The first access step for Claude Models on Google Cloud (Anthropic managed) is to set the project in the gcloud CLI. Nadia runs this command, replacing `my-project-id` with the client's project ID:

```bash
gcloud config set project my-project-id
```

To see which project gcloud is using, she runs:

```bash
gcloud config get-value project
```

One caution applies when she moves on to Python. The `AnthropicGoogleCloud` client reads the project ID from the environment variable `ANTHROPIC_GOOGLE_CLOUD_PROJECT`, and the project set in gcloud can be a different one. To confirm which project her requests use, she checks the variable.